Error handling that only inspects search results for error codes will miss one failure of Claude's web search tool. When an administrator has turned web search off for the organization, the Messages API rejects a request that includes the tool with HTTP 400 and an `invalid_request_error` saying web search is not enabled. Organizations have web search on until someone disables it. The switch, along with the option to restrict which domains get searched, is in the Claude Console under Settings > Capabilities, at platform.claude.com/settings/capabilities.